**I always fix size errors in Claude Code with `/compact`. This time I got "Request too large for the API's 32MB request limit". Same fix?**

Not this time. That wording means the messages alone exceed the 32MB limit on the raw request body, so the error says `compacting cannot make it fit` and Claude Code does not retry.

Press Esc twice to step back past the turn that added the large content, or run `/clear` to begin a fresh conversation. In non-interactive mode, the message tells you to reduce the input or start a new session instead. Claude Code uses this wording only when the request went straight to the Claude API and the API rejected it; proxies, gateways, and cloud providers produce the general message.